Only requests that travel through `claude.googleapis.com` reach Cloud Audit Logs for Claude Models on Google Cloud (Anthropic managed), and the entries are filed under that service name. An administrator who wants to see what was changed in the Claude Console therefore needs a second place to look. That place is the Activity Feed, which belongs to the Compliance API, and the Compliance API has to be turned on.